**Claude Fable 5.2 noticed a bug next to my change and only mentioned it. Why not fix it?**

*I assumed a coding model would clean up whatever it found along the way.*

See whether your prompt says who owns the code, because that affects how Claude Fable 5.2 works. Anthropic tested it on small coding tasks using prompts that were silent about ownership. In that situation the model showed two tendencies: it built on top of the structure already there, and it flagged neighboring problems in its report while leaving them unrepaired. That matches what you saw. State the code's ownership in the prompt, and review older coding prompts for this gap when you move them to Claude Fable 5.2.